A marketing lead finds the legal assistant's drafts cluttered with bracketed tags and asks the product counsel to strip them out, and to stop demanding evidence for every ad claim while she is at it.

The `/product-legal:customize` skill in the claude-for-legal product-legal plugin tells Claude to flag this as guardrail degradation. It calls three markers load-bearing and says not to remove them: the `[review]` flag, source attribution tags, and `[verify]` tags on cited regulations.

The second request runs into the same guardrail. According to the skill, the substantiation requirement on claims is the thing `/marketing-claims-review` exists for, and weakening it defeats that skill. The product counsel can expect Claude to raise that warning if she asks to loosen it.